Suppose a dynamic workflow run in Claude Managed Agents (beta) should double-check its items, survive a failed agent, know today's date, or stop after a set time. Each of these can be requested in plain language, because the agent composes the workflow by following its instructions. The requests go in the agent's system prompt, phrased for its domain, as in these two lines for contract review:

```text
One agent failing must not fail the run. List a contract whose agent failed as not covered.
Give the run a one-hour time limit.
```